How many state variables does a code path write before the boundary it precedes, and how many allocation, free and pointer arithmetic sites does it contain when the language is memory-unsafe? How deeply nested are the formats it parses, how many length or count fields do they hold, and how many message or record types does the dispatch point accept? Those figures, plus cyclomatic complexity per function and reachable lines of code, replace descriptive adjectives and are recorded per item when Claude assesses complexity in the Early Reachability Audit, stage 2 of attack-surface analysis in Anthropic's Claude Security plugin.